When a notice of proposed rulemaking (NPRM) has a comment window open, a legal team needs to see the deadline, decide whether to file and record the outcome as filing, not-filing or waived. Anthropic's claude-for-legal repository on GitHub covers that work with a skill in its Regulatory Counsel plugin (regulatory-legal). Running `/regulatory-legal:comments` reviews the open periods, and adding the optional `--decide CMT-ID` argument logs a decision for one item. The skill's name is `comments`.